**`$.store` in Claude Code mods**

`$.store` is a key-value store available to a Claude Code mod, a plugin with hook code. Its contents persist between sessions on your machine, so a saved value is still there after Claude Code restarts. `$.store.set` writes a value and `$.store.get` reads it back, for example in a `session.start` hook. In JavaScript:

```javascript
// Save
await $.store.set('count', count)

// Read back
const saved = await $.store.get('count')
```